**After upgrading the MCP Inspector package**

Once you upgrade `@modelcontextprotocol/inspector`, run `mcpdo daemon stop` before carrying on with the experimental `mcpdo` client. You don't start the replacement by hand, because whichever command you run next brings up a fresh daemon. The step is needed because `mcpdo` compares its release with that of the running `mcpdod` daemon, which holds its MCP server connections. When the two releases differ, it refuses the daemon with `daemon_version_mismatch`.